**Counting Claude tokens through Microsoft Foundry**

Someone who uses Claude through Microsoft Foundry supplies two platform-specific values to count a message's tokens: the Foundry resource and the Foundry API key. The resource goes in front of `.services.ai.azure.com` in the host, and the path keeps an `/anthropic` segment before `/v1/messages/count_tokens`. The key is sent in a header called `api-key`. Put together, the POST to the beta count_tokens endpoint uses this address and credential:

```text
POST https://$ANTHROPIC_FOUNDRY_RESOURCE.services.ai.azure.com/anthropic/v1/messages/count_tokens
api-key: $ANTHROPIC_FOUNDRY_API_KEY
```